Work that might have stayed on hold began to get done at one Indian fintech company once individual team members could run projects from start to finish on their own. Initiatives that had sat lower on the priority list were picked up and finished faster. The team at CRED attributed this change to Claude Code, Anthropic's command line coding tool, in the customer story Anthropic published about the company.